To make fast mode available in Code within Claude Desktop, an administrator edits the model list in the managed configuration, which is the `inferenceModels` key. Where the same Claude model is named by more than one entry, all of those entries need the setting. The per-entry field that does this is `supportsFastMode`, which Claude Desktop gained on 2026-12-29 with v20.10192.0.